**Q: Only two of our people can't get into Claude through Entra SSO, and everybody else is fine. Do I still need to go rework the whole SCIM mapping?**

Start with those two people's user profiles in Microsoft Entra ID instead. When the email from SCIM provisioning and the email from single sign-on (SSO) disagree, the number of people affected tells you where to look. One or two affected people calls for checking their profiles directly in Entra. If most or all provisioned people share the same format mismatch, the problem is systemic, and the fix belongs in the SCIM attribute mapping configuration. This triage is for Claude Enterprise plans and Console organizations that use SCIM provisioning.